A water utility loads its plugin inventory into a reporting database every night. The schema designer wants each category column restricted to the values seen so far, so that one unexpected entry aborts the import.

That design will break when a value is added. In the Plugins API for Claude Enterprise organizations, string values might gain new members at any time, including component types, `reach`, scan fields, marketplace `source`, and error codes. A client should treat a value that it does not recognize like any unknown string and keep running.

Plain text columns suit the database, and any display mapping needs a fallback. In this Python example, `KNOWN_LABELS` is the utility's own dictionary:

```python
def label(value):
    return KNOWN_LABELS.get(value, value)
```

An unrecognized `error_code` on an error response is handled the way its HTTP status would be.